Her company has accounts with several cloud vendors, and Amara, the procurement lead, is filling in a comparison sheet before IT picks one for the desktop assistant. One column asks who handles employees' conversations once they leave the laptop.

For Claude Desktop on third-party (3P), the answer changes with the inference provider. With Google Cloud's Agent Platform or Amazon Bedrock, data handling at the inference endpoint is governed by the cloud provider, so those two rows name the cloud vendor. Microsoft Foundry works differently: Anthropic operates the Claude models there and handles conversation data as an independent processor for Microsoft. The Foundry row therefore has to name Anthropic in that role.

Amara should not copy one answer down the column just because all three are cloud platforms. The app's telemetry settings don't alter any row either, since they do not change how the provider handles conversation content.